**Claude stopped referring to a spreadsheet I'd uploaded with `container_upload` right after I compacted the conversation. Is that a bug?**

It's expected. On-demand compaction (beta on the Messages API, header `compact-2026-09-04`) swaps your earlier messages for one `compaction` block that holds a text summary and a signature. Four kinds of content can't ride along in that summary: images, documents, `container_upload` blocks and fetched URLs. If they sat inside the summarized messages, they are gone from the conversation once the block replaces those messages.

Before your next turn, work out which of those items the remaining work depends on. Upload the spreadsheet again, or restate the details from it that Claude still needs.